# Pre-release checklist: a TypeScript agent that compacts through the tool runner

This checklist covers an agent on Claude Opus 5.6 that uses the Claude TypeScript SDK's tool runner together with on-demand compaction. On-demand compaction is a beta feature in which a request with the `compaction` parameter returns a signed summary block, and that block then stands in for the earlier messages.

1. **The runner has the beta.** Create it with `compact-2026-09-04`, since the runner never adds that beta for you. A compaction request sent without it fails with a 400 saying the `compaction` parameter `requires anthropic-beta: compact-2026-09-04`. A later request that carries the block but lacks the header fails less helpfully: its 400 validation error says `compaction` is not one of the expected content block types and never names the header.
2. **Your code picks the moment.** Any completed turn is a valid point. Choose a token limit under the model's context window and compare it with your estimate of the next request.
3. **The trigger is one call.** Call `compactBeforeNextTurn()` on the runner. The runner lets the turn in progress and its tool calls finish, then sends the compaction request and swaps its history for the returned message.
4. **`remaining` is unset.** The runner forwards a task budget as configured, so a value in `output_config.task_budget.remaining` makes the compaction request return a 400.
5. **The summary stays out of the interface.** On Claude Opus 5.6 and Claude Sonnet 5.6, the default summarization prompt directs Claude to omit values that the system prompt or system messages mark as not to be revealed, and to retain the rule guarding each one. It permits what the user shared. A custom prompt should repeat those directions. Confidential values can still get through, so end users should not see the summary.